**I switch to my wide dashboard layout whenever `displayMode` is `fullscreen`. That means my MCP App has the whole chat area, right?**

Not necessarily. An MCP App view, one rendered instance of your UI in Claude, can read its current mode from the `displayMode` field of the host context. On the web and in Claude Desktop, though, that value is `fullscreen` both when the view fills the chat area and when it sits in the side panel next to the conversation. The field can't tell those two places apart. The side panel can be as narrow as about 320 pixels, so base the layout on `hostContext.containerDimensions`, which reports the container's size in pixels.